Too early and the agent knows nothing; too late and it has already rewritten half the spreadsheet. That is the dilemma for someone building a budget-model repair agent on a Haiku model, who needs a starting point for when to prompt it to get help.

With the advisor tool, a beta feature of the Messages API (`advisor-tool-2026-03-01`), the working model is the executor and the stronger model it consults is the advisor. The nudge pattern sends a reminder message when the executor hasn't made that call. A constant in the application's own Python loop controls the moment:

```python
NUDGE_TURN = 2  # inject before this assistant turn if no advisor call yet
```

The default of 2 puts the reminder just before the second assistant turn. By then the executor has typically oriented on the task but has not committed to an approach. An executor that already calls reliably from turn N needs a value above N instead.